**Is it risky to run the kill command in the wrong sandbox pod? Two are `Terminating` on our self-hosted Claude Managed Agents cluster, and I'm tempted to guess.**

Don't guess: run in another session's pod, the command ends that session's work. Print each pod's session ID first, with the pod's name in place of the example:

```bash
kubectl -n cma logs cma-sandbox-x7k2p -c fetch | grep "assigned session"
```

If that prints nothing, add `--previous` after `fetch` and try again. A pod that still shows no ID should be treated as your session's. Then end the processes in each pod of your session:

```bash
kubectl -n cma exec cma-sandbox-x7k2p -c worker -- \
  /bin/sh -c 'kill -KILL -1'
```

`/workspace` can go with the pod, so settle beforehand whether to copy the files.